**Tracing one call to Claude's long-document summarizer, step by step (Python SDK)**

Meta-summarization handles legal text that surpasses Claude's context window, whether that is one long document or many related ones. It cuts the text into manageable chunks, summarizes each on its own, and has Claude merge the results. This trace follows a 65,000-character agreement, a size chosen for easy arithmetic, through Anthropic's Python example. Here `summarize_document()` is a helper that summarizes one piece of text in one request, and the final prompt is shortened.

```python
def chunk_text(text, chunk_size=20000):
    return [text[i : i + chunk_size] for i in range(0, len(text), chunk_size)]

def summarize_long_document(
    text, details_to_extract, model="claude-opus-5-6", max_tokens=16000
):
    chunk_summaries = [
        summarize_document(
            chunk, details_to_extract, model=model, max_tokens=max_tokens
        )
        for chunk in chunk_text(text)
    ]
    final_summary_prompt = f"""...
    <chunked_summaries>
    {"".join(chunk_summaries)}
    </chunked_summaries>
    ..."""
    response = client.messages.create(
        model=model,
        max_tokens=max_tokens,
        system="You are a legal expert that summarizes notes on one document.",
        messages=[{"role": "user", "content": final_summary_prompt}],
    )
    return next(block.text for block in response.content if block.type == "text")

long_summary = summarize_long_document(document_text, details_to_extract)
```

1. **Slicing.** The index `i` takes the values 0, 20,000, 40,000 and 60,000. Three slices hold 20,000 characters each and the last holds 5,000. Every slice begins where the previous one ended, so nothing overlaps.
2. **Requests one to four.** Each slice goes to Claude Opus 5.6 (`claude-opus-5-6`) with `max_tokens` at 16000, the function's defaults. Afterward `chunk_summaries` holds four strings.
3. **Assembly.** The four strings are joined with no separator and placed between `<chunked_summaries>` tags.
4. **Request five.** One more `client.messages.create` call carries that prompt as its only user message, under a system prompt that casts Claude as a legal expert summarizing notes on one document.
5. **Return.** The function scans `response.content`, stops at the first block whose type is `"text"`, and hands back that block's text, which lands in `long_summary`.